**Where to find search, docs and credit balance in the Claude Console**

To run a search, open the docs or check the credit balance, a Claude Console user looks along the top of the interface. All three now sit in a new top bar. That bar arrived with the Claude Console's new navigation, the same change that, according to Anthropic's changelog, sorted the sidebar's pages into sections.